Cursors (`after_id`, `before_id`) and page tokens (`page`) in Anthropic's Compliance API are opaque, meaning a client returns the string exactly as it was received. Their internal format is not stable, so logic that parses them will break without notice. A further rule applies to the cursor parameters: each request may set `after_id` or `before_id`, but not both.